**Q: Syntax for starting a study session in the claude-for-legal law-student plugin?**

Invoke the `session` skill as `/law-student:session` and follow it with arguments in this shape:

```
<subject> <n> [--mbe | --essay | --flashcards]
```

The subject and the number of questions come first, and the flag that picks the method is optional. Two examples:

```
/law-student:session Evidence 10
/law-student:session Contracts 5 --essay
```

If you leave out the subject or the number, the skill tells Claude to ask for them: "What subject, and how many questions? (e.g., `Evidence 10` or `Contracts 5 --essay`.)"